**How does a client find out whether a server supports MCP Events?**

It checks the server's capabilities. A server that supports the Events extension of the Model Context Protocol (an official extension, in Beta) advertises the extension identifier in its `server/discover` capabilities:

```
io.modelcontextprotocol/events
```

On the client side, the same identifier may be declared in the client's per-request capabilities. Note the difference between the two sides: the server advertises the identifier, while the client's declaration is something it may do. This capability negotiation is the first step, and after it the client moves on to discovery by calling `events/list` to see which event types the server offers.